**Reviewing mounted config before a runner update**

Settings, rules, hooks and `env` values sitting in a mounted ConfigMap or Secret take effect in sessions once a Claude Code self-hosted runner is updated far enough. This affects any volume at or beneath the host config directory, by default `~/.claude`, in self-hosted environments (public beta, Team and Enterprise). Check that content first. Teams that already move those files by hand, with a hook or wrapper script that links or copies them into `CLAUDE_CONFIG_DIR` for a session, should limit that step to files not yet present. The threshold for this behavior is Claude Code v2.1.339.